**Import history**, in **Settings > Import & export** of Claude Desktop on third-party (3P), lists imports with a **Remove** option next to each. After a user re-imports an export to recover attached files skipped for low disk space, both imports should stay in the list. **Remove** next to the first import deletes every session that it brought, not only the copies without files. **Remove** next to the newer import deletes the copies that have the files.